**The `imgroup` scopes**

`imgroup:read:admin`, `imgroup:write:admin` and `imgroup:master` are the classic Zoom OAuth scopes for Zoom Team Chat Groups, which the API names call IM directory groups. The read scope covers three APIs: listing IM directory groups, retrieving one and listing its members. The write scope keeps those three and adds creating, updating and deleting groups, plus adding and deleting members, for eight in total. `imgroup:master` has the same eight for a sub account's groups, per the Zoom plugin's classic scopes reference in `anthropics/knowledge-work-plugins`.